# Cursors and delivery guarantees in MCP Events

MCP Events (`io.modelcontextprotocol/events`) is a Beta extension to the Model Context Protocol that lets a client subscribe to things happening in an upstream system, such as a mailbox or a repository. Each event arrives as an occurrence with the fields `{eventId, name, timestamp, data, cursor}`. Two of those fields, `cursor` and `eventId`, determine what a client can rely on.

A **cursor** marks a position in the event stream. The server defines it, and it is opaque to the client, which stores it and hands it back. Cursors give at-least-once delivery under two conditions: the upstream is durable, and the client resumes from the last cursor it received. If either condition fails, the guarantee does not apply.

At-least-once delivery means that a client may see the same event twice. The `eventId` of an upstream event is stable, so the client can recognize a repeat within a subscription and discard it.

Replay is not available everywhere. It is optional, and it is decided per event type. When an event type has no addressable history, the server returns `cursor: null`. A client subscribed to such a type always starts from the present moment and has to accept that whatever occurred during a gap cannot be recovered.

The opposite problem is having too much history. A host that has been offline for a week holds a stale cursor, and resuming from it could bring a week of events. Passing `maxAgeMs` together with the stale cursor bounds the replay, so that the host receives at most a recent window, for example the last five minutes.